# Worked example: from a foreground test to a background run

Dana wants invoices and receipts grouped in her Gmail account. She uses the Accounting Email Listener, a Python script from the email-agent demo in anthropics/claude-agent-sdk-demos, which finds accounting-related emails automatically and gives them a green 'finance' label that it creates itself. Her Gmail API credentials are already set up.

She could install dependencies with `chmod +x setup_listener.sh` and `./setup_listener.sh`, but she prefers the manual route and then starts the script:

```bash
python3 -m venv venv
source venv/bin/activate
pip install -r requirements.txt
python accounting_email_listener.py
```

The listener reports in real time. Its console output gives the number of accounting emails found, the subject and sender of each one labeled, and the wait until the next check:

```
[2024-10-29 14:30:00] Checking for accounting emails...
  Found 3 new accounting-related email(s)
  ✓ Labeled: Invoice #12345 - October 2024... from accounting@company.com
  ✓ Labeled: Payment Receipt - Transaction... from payments@service.com
  ✓ Labeled: Monthly Budget Report... from finance@organization.com
  Successfully labeled 3 email(s) as 'finance'

Next check in 5 minutes...
```

Satisfied with the test, Dana presses `Ctrl+C`. The listener stops gracefully and prints the total number of emails processed before it exits.

For ongoing use she moves it to the background, sending output to `listener.log`:

```bash
nohup python accounting_email_listener.py > listener.log 2>&1 &
```

Her alternative was screen: start a session with `screen -S email-listener`, run the script inside it, and detach with Ctrl+A, then D.